**New to the Compliance API. When a workspace gets put on or taken off a telemetry destination's list, how do I tell which workspace and which destination?**

Both events name the pair directly. In the results of `GET /v1/compliance/activities`, the `platform_telemetry_destination_workspace_added` and `platform_telemetry_destination_workspace_removed` activities each carry two strings. `telemetry_destination_id` identifies the destination, with a tagged ID such as "tdst_01HX...". `workspace_id` is the tagged ID of the workspace that was put on the list (for the added event) or taken off it (for the removed event), such as "wrkspc_01HX...".

An excerpt of an added activity:

```json
{
  "type": "platform_telemetry_destination_workspace_added",
  "telemetry_destination_id": "tdst_01HX...",
  "workspace_id": "wrkspc_01HX..."
}
```

Neither field is marked optional on these two activity types.